**Doesn't `SessionStore` back up everything my agent saved?**

*I set up a `SessionStore` for my Claude Agent SDK app and assumed I was covered. After the container moved nodes, the chat history came back, but the project's `CLAUDE.md` and the files the agent generated were gone.*

That is expected behavior. `SessionStore`, the adapter that copies session data to durable storage, handles transcripts only. It does not mirror `CLAUDE.md` memory files, and it does not mirror other artifacts in the session's working directory. Those live on the container's filesystem by default, so they are lost on a restart, a scale-down, or a node move. To keep them, either mount a shared volume or sync the files separately with your own mechanism.